**Adding a fact to Claude's memory in the older Settings layout**

To make Claude's memory hold a particular piece of information, someone on the legacy memory experience with the older Settings layout enters it as an edit. The person opens Settings > Capabilities, clicks "View and manage memory," and adds the detail. This covers cases such as a non-work personal detail that an import from another AI provider didn't carry over. These directions are only for legacy memory. An older layout that shows Settings > Memory belongs to the new memory experience, which has its own steps.